# Four Mistaken Assumptions About Claude Managed Agents (Python SDK, Beta)

Claude Managed Agents separates the *agent*, a stored and versioned configuration, from the *session*, one run of that agent in an environment. Several natural guesses about this beta API turn out to be wrong.

**"The MCP server's token goes next to its URL."** An agent's `mcp_servers` list identifies each MCP server by name and URL and carries no authentication. Credentials live in vaults, and each session brings them along through the `vault_ids` argument of `client.beta.sessions.create`.

**"A file ID is all a session needs to receive a file."** The entry in the session's `resources` list has three keys: `"type"` set to `"file"`, `"file_id"` holding the `id` of the uploaded file, and `"mount_path"` giving its location.

```python
resources=[{"type": "file", "file_id": file.id, "mount_path": "/data.csv"}]
```

**"An empty file list means the agent wrote nothing."** Output files need about 1 to 3 seconds to be indexed after the session emits `session.status_idle`. A `files.list` call made inside that window can come back empty, so repeat it once or twice before concluding anything.

**"The listed filename is a fine place to save the download."** Treat `f.filename` as untrusted and keep it out of local paths. Give each session its own folder, name the saved copy after `f.id`, and let the filename appear only in a message:

```python
out_dir = os.path.join("session_files", session.id)
os.makedirs(out_dir, exist_ok=True)
out_path = os.path.join(out_dir, f.id)
client.beta.files.download(f.id).write_to_file(out_path)
print(f"Saved {f.filename} to {out_path}")
```